**Questions and answers: what is on the FactSet AI-Ready Data tool list?**

*What is FactSet AI-Ready Data?*
It is a Claude marketplace listing that uses AI-powered tools to connect Claude with financial data and analytics from FactSet. The "Add to Claude" button on the listing is the way to add it.

*How many tools does it name, and how can they be recognized?*
There are 24. Every name opens with "FactSet_", so a name such as FactSet_Fundamentals or FactSet_GlobalPrices is typical of the whole set.

*Do any tool names refer to deals or private markets?*
Yes. The list includes FactSet_MergersAcquisitions, FactSet_PrivateEquityVC and FactSet_PrivateCompany.

*Are debt, ownership and governance represented?*
Three names cover those words: FactSet_DebtCapitalStructure, FactSet_Ownership and FactSet_CorporateActivismGovernance.

*Which names mention entities, people or events?*
Those are FactSet_EntityReference, FactSet_People and FactSet_CalendarEvents.

*What else appears that a reader might not expect from the product's title?*
FactSet_SupplyChain, FactSet_TermsConditions and FactSet_UnstructuredContent are all on the list. So are three tools with shortened names, written exactly as FactSet_GeoRev, FactSet_RBICS and FactSet_QFL.

*Is there one tool named for screening, or more than one?*
Two tools are screeners. FactSet_CompanyScreener has "Company" in its name and FactSet_FundsScreener has "Funds." FactSet_FundsETF appears as an additional entry alongside them.